**How many entries fit in the Claude Console IP allowlist, and must I enter addresses one by one?**

The limit was 1,000 per organization, and ranges were allowed. When the IP allowlist arrived in the Claude Console in beta on November 5, 2026, it accepted IPv4 and IPv6 addresses or CIDR ranges, a notation that describes a block of addresses in one entry.

With a list set up, requests to covered services from addresses not on it were refused. That limited where a leaked API key could be used. The rule applied to covered services, so read the IP allowlisting documentation to see which ones those are. Include every address your own systems call from, because the refusal depended on the address.